**Q: Is there a history-size cutoff I should know about before dropping from 0.20.0 to 0.16? We have a weeks-long refactoring session on Claude Haiku 4.5.**

Yes, and it's 200,000 tokens. On self-hosted Claude Managed Agents 0.16.x or earlier, a Claude Haiku 4.5 session whose history exceeds 200,000 tokens ends at its next turn, and that ending is permanent. If your refactoring session is that long and you need its results, have it complete the task while 0.20.0 is still running. Redeploy the older release only after you have what you need from every such session.